**How a Claude for Legal dashboard is organized**

Anthropic's claude-for-legal repository on GitHub holds reference agents, skills and data connectors for legal workflows. One of its files, `references/dashboard-template.md`, is the template that the "Dashboard offer" guardrail points to. Its opening instruction is to keep dashboards simple and consistent, because "the value is speed of comprehension, not visual polish."

The template fixes six parts, always read from top to bottom:

1. A one-line title with metadata: what the dashboard is, when it was generated and what it covers.
2. Summary stats.
3. The reviewer note.
4. One or two charts.
5. The table.
6. A decision tree that asks "What next?" and offers the same options as the text output.

Clever layouts are ruled out. When every dashboard looks the same, the reader knows where to look.

Two of the six parts deserve closer attention. The summary stats are the counts that matter, color-coded, and the template calls them the most valuable line and says to make them scannable. Its sample counts findings by severity and adds how many are due this week:

```
40 findings: 🔴 3 blocking · 🟠 8 high · 🟡 15 medium · 🟢 14 low — 6 due this week.
```

The reviewer note follows directly. It uses the same one-block format as any other output, covering sources, scope, flags and before-relying. The template gives the reason in one sentence: "Dashboards don't skip the safety metadata."